A Python agent loop whose history includes `role: "system"` entries with `clear_at: "next_user_message"` depends on a Claude API beta, turn-scoped system messages, and has to name it in its requests. For Claude Fable 5.1 the SDK call looks like this:

```python
response = client.beta.messages.create(
    model="claude-fable-5-1",
    max_tokens=16000,
    betas=["mid-conversation-system-clear-at-2026-08-21"],
    tools=tools,
    messages=messages,
)
```

The method is `client.beta.messages.create`. To annotate messages, tool definitions and tool results, the loop imports `BetaMessageParam`, `BetaToolParam` and `BetaToolResultBlockParam` from `anthropic.types.beta`.